**Client-side fallback as the Microsoft Foundry option**

Client-side fallback is one of two ways to handle a refused Claude request on Microsoft Foundry; writing your own retry is the other. Both replace server-side fallback, the beta feature in which the API itself retries a refusal on another model. That feature isn't available on Microsoft Foundry, and its `fallbacks` parameter draws a 400 `invalid_request_error` there. Leave `fallbacks` out of Microsoft Foundry requests and let the client take care of the second attempt.